A small team runs a meeting-notes app that sends transcripts to Claude for summaries. Some transcripts are ten minutes long and others run three hours, and the developer has been guessing their size by dividing the character count by four. The guesses are too rough to decide which model gets which transcript, or when to trim one.

Token counting on Claude Platform replaces that guess. It determines how many tokens a message contains before the message is sent to Claude. Knowing the number ahead of time serves three purposes: managing rate limits and costs proactively, making model routing decisions, and optimizing a prompt to a specific length. The notes app can send each transcript, along with its system prompt, to the Claude API's `messages/count_tokens` endpoint, read the count, and then choose a model or shorten the transcript before asking for the summary.